Forty turns into a co-writing session, a novelist using a fiction-drafting app flips a switch labeled "British spelling." The developer's first idea is to tack a sentence onto the top-level system prompt. With prompt caching on in the Claude Messages API, that edit would invalidate the system cache and the cached message history behind it.

A mid-conversation system message avoids this. On a model that supports such messages (Claude Sonnet 5 does not), the developer leaves the original system prompt alone and sends the new instruction as the text of a message with the `system` role, appended to the conversation. In Python:

```python
messages.append({
    "role": "system",
    "content": "Use British spelling from now on.",
})
```

Everything ahead of this message is unchanged, so the cached prefix still matches on the next request.